**How a running Claude Desktop app learns about changed settings**

When administrators change settings in the Enterprise Admin Console, an open copy of Claude Desktop checks for the change on a schedule: once every 10 minutes by default. Each start of the app also verifies the user's sign-in and fetches the configuration. All of those requests go to `api.anthropic.com`. Signing in takes a different path: the app reaches `claude.ai`, whose sign-in pages pull scripts and browser checks from additional required hosts.